Turning a CSV file into a narrative HTML report is the job of an analyst agent built in the Claude Managed Agents cookbooks, and the agent does it with pandas and plotly. Building it involves four steps: configuring the environment and agent, mounting the dataset, streaming the run, and collecting the generated artifacts. The notebook that teaches this is `data_analyst_agent.ipynb` in the `anthropics/claude-cookbooks` repository.